# Glossary: five thinking terms for a move to Claude Opus 5.6

These terms come up when Messages API code is switched to Claude Opus 5.6 (`claude-opus-5-6`), where adaptive thinking is on for every request.

**Progress update.** Text that Claude Opus 5.6 writes between tool calls and that runs longer than a sentence or two. It is delivered in a `thinking` block, and `thinking` blocks are empty by default. Text between tool calls that is shorter than this stays in ordinary `text` blocks.

**`display`.** A field of the `thinking` object that asks for summaries. The value `"summarized"` fills the blocks with summaries of both the reasoning and the progress updates, mixed together. The value `"updates"` covers progress updates alone and leaves the reasoning hidden; it is in beta and needs the `thinking-display-updates-2026-08-18` beta header.

**Summary.** The content of a non-empty `thinking` block on Claude Opus 5.6. It is not the model's original wording, so use it for display only. To show it, go through the response in order and render each `text` block and each non-empty `thinking` block. Prompting the model for progress updates is another option.

**`between_tools`.** A thinking type on Claude Sonnet 5.5 that turns off up-front thinking and puts a summary in each progress update. Claude Opus 5.6 answers it with a 400 error. Progress summaries there come from adaptive thinking plus one of the two `display` values.

**Thinking budget.** The `budget_tokens` number in `thinking: {"type": "enabled", "budget_tokens": N}`. Claude Opus 5.6 rejects this with a 400 error and uses effort levels in its place:

```python
# claude-opus-4-6
thinking={"type": "enabled", "budget_tokens": 10000}

# claude-opus-5-6
thinking={"type": "adaptive"}, output_config={"effort": "medium"}
```